Tomás manages a product that charges customers by API usage. He added a line to his triage prompt sending usage-related tickets to the platform team, and the billing team now says its tickets are going missing.

The Claude Cookbook tutorial on Managed Agents prompt versioning (April 7, 2026) recorded this failure. Its triage agent, whose model setting defaults to `claude-sonnet-5-5`, received a version 2 rule: route any ticket mentioning API usage, rate limits, quotas or request volume to api-platform, ahead of any other consideration. On twenty labelled tickets, five per team, billing accuracy fell from 4/5 to 2/5. The api-platform, auth and dashboard teams stayed at 5/5.

The rule was too broad, because billing tickets on a usage-billed API product also talk about API usage. Tomás can expose the same problem by scoring his old and new Managed Agents versions against one labelled set and reading the results per team.